When tools for a Managed Agents session execute in a sandbox that you host, the API is not the one running them, so their OpenTelemetry spans come from the Anthropic SDK. Each tool execution in that self-hosted sandbox is recorded by the component that performs it, provided SDK tracing is configured in its process. That component is the environment worker, and it has this tracing behavior in the Go, Python, and TypeScript SDKs.